Students on a PHP chemistry-revision site say the explanations feel slow, since the whole answer lands at once after a pause. The developer's code waits for a finished reply, and he wants to handle the response piece by piece while it is produced.

Two methods in the Anthropic PHP SDK cover the two styles. `$client->messages->create(...)` returns a complete message, with its blocks in `$message->content`. `$client->messages->createStream(...)` returns a stream of Server-Sent Events (SSE), which a `foreach` loop consumes one event at a time:

```php
$stream = $client->messages->createStream(
    maxTokens: 1024,
    messages: [['role' => 'user', 'content' => 'Hello, Claude']],
    model: Model::CLAUDE_OPUS_5_6,
);

foreach ($stream as $event) {
    echo $event->type . PHP_EOL;
}
```

The loop above prints each event's type. Events arrive incrementally only if the HTTP client returns the response body incrementally. When Guzzle is the discovered client, the SDK sets it up for streaming automatically.